With a demo due tomorrow, a freelancer building a spreadsheet-cleaning agent for an accounting client has no time to write an approval interface. She only needs to say yes or no a few times while the agent works. Claude Managed Agents (beta) offers a terminal route for answering tool calls that have paused for approval:

```
ant beta:sessions connect
```

The command shows the waiting call. When she allows or denies it, the command sends the `user.tool_confirmation` event for her, the same event an application would send from code. Calls wait in this way when their tool has the `always_ask` permission policy, or when the `auto` policy's server evaluation reaches no determination. A call that the server denied under `auto` is not waiting, and a client cannot override it.